An IT administrator at a design firm is clearing unused apps out of Slack, and the Claude app is on the list. Before removing it, he wants to tell staff what will happen to their past exchanges with Claude.

For Claude Tag, the Slack integration in beta on Team and Enterprise plans, there are two separate answers. On Claude's side, conversations are automatically deleted from Claude within 30 days if the integration is disconnected or the app is uninstalled. No manual cleanup is needed for that.

The conversations in Slack itself are a different matter: they follow the organization's Slack retention policies. The 30-day window applies to deletion from Claude and does not describe how long the messages stay in Slack. His note to staff can therefore give the 30-day limit for Claude and point to the firm's Slack retention policy for the threads.